**Coverage or wording: choosing between two reference-based metrics**

Two different questions can be asked of a legal summary from the Claude API. The first is whether it covers the content that an expert put in the reference summary, which is mainly a matter of recall. The second is whether its phrases and terms match those of the reference, which is measured as the precision of n-grams (short word sequences). For coverage, use ROUGE scores. For matching phrasing, use BLEU scores, a metric adapted from machine translation.